Aisha has just taken over administration at a mid-sized nonprofit. Her predecessor left a note saying that requests for some integrations were blocked, but not which ones. She wants the full picture first, then a closer look at a single case, from a short Go program.

The Anthropic Go SDK reads connector request blocks through the beta resource `client.Beta.Organization.ConnectorRequestBlocks`. `List` calls GET /v1/organizations/connector_request_blocks and hands back `*pagination.PageCursor[anthropic.BetaConnectorRequestBlock]`, a cursor-paginated page. For one entry, `Get` takes the `directoryConnectorID`, calls GET /v1/organizations/connector_request_blocks/{directory_connector_id} and returns `*anthropic.BetaConnectorRequestBlock`.

```go
var listParams anthropic.BetaOrganizationConnectorRequestBlockListParams
page, err := client.Beta.Organization.ConnectorRequestBlocks.List(ctx, listParams)

var getParams anthropic.BetaOrganizationConnectorRequestBlockGetParams
block, err := client.Beta.Organization.ConnectorRequestBlocks.Get(ctx, directoryConnectorID, getParams)
```

The first argument, `ctx`, is a `context.Context`.